Hugo, who is learning web development, likes to ask Claude Code quick side questions while he works. He used to flip back through earlier ones with the plain arrow keys, and after an update those keys no longer do it.

Side questions in Claude Code go through the `/btw` command, and version 2.1.257 changed the keys for browsing its history. The old keys were `←` and `→`. The new ones are `Shift+←` and `Shift+→`, with `[` and `]` as an alternative pair. These keys step through recent side questions and back to the live answer. To reread what he asked a few minutes ago and then return to the current reply, Hugo holds Shift with the arrows or uses the bracket keys.